**Q: What does the pull request workflow look like for the Anthropic Terraform provider? I've contributed to plenty of projects and just want the house rules.**

CONTRIBUTING.md in anthropics/terraform-provider-anthropic lays out six steps:

1. Fork the repository and create a branch from main.
2. Make your changes, following the project's code style, which is the standard gofmt formatter run through `scripts/format`.
3. Add or update tests as appropriate.
4. Update the documentation if your change affects public APIs or user-facing behavior.
5. Run the test suite and confirm that all tests pass.
6. Open a pull request that clearly describes the change and its motivation.